Strict tool use (`strict: true` on a tool definition, which enforces JSON Schema on Claude's tool inputs) is stable on seven platforms: the Claude API, Amazon Bedrock, Amazon Bedrock (bedrock-runtime), Claude Platform on AWS, Claude Models on Google Cloud (Anthropic managed), Claude Models on Google Cloud (Google managed), and Microsoft Foundry. On each of them it is offered through the Messages API.